A chemist at a biotech company receives a link to a colleague's Claude Science chat about a binding site. He wants to look closely at the protein structure himself, but he has never set up anything science-related in Claude and assumes he must install something first.

As a teammate in the same Team or Enterprise organization, he can open the shared chat on a computer and explore figures, tables, protein structures, and other results in interactive viewers. Adding the **Claude Science** plugin isn't necessary, as long as his organization makes it available to him.

The viewers do depend on an organization setting: **Artifacts** must be on in **Organization settings > Artifacts**. If results don't open interactively, that setting is worth checking, along with whether he is on a computer.